**If I turn off a Claude API telemetry destination during a collector migration, the spans queue up and get sent once I turn it back on, right?**

No, there is no catch-up. Spans produced while a Claude API telemetry destination is disabled aren't delivered later.

The `state` field of the destination, which is your organization's registered OpenTelemetry endpoint, has one of two `type` values. With `enabled`, the destination receives the spans of the workspaces it covers. With `disabled`, the API delivers nothing to it. A destination created with `POST /v1/organizations/telemetry_destinations` starts out like this:

```json
{
  "state": { "type": "enabled" }
}
```

For your migration, expect that destination to have a gap in its traces for the whole period it spends disabled.